Two lookups in Zoom's Visitor Management share a classic OAuth scope: finding an invitation through Invitation details by invitationID, and seeing visitors through Get a list of visitors by location. The Zoom plugin for Claude, in the anthropics/knowledge-work-plugins repository, lists both APIs under the description "View visitor management information". The scope that carries that description is `visitor_management:read`.